At a design agency, several contractors use company laptops but sign in with personal accounts, and one developer has set up his own provider. The endpoint administrator wants a block on an experimental coding feature to reach them too.

The Claude Desktop notice of 2026-12-02 about the experimental Code Mode, then coming to the Code tab, covered this case. Setting `CLAUDE_CODE_EXPERIMENTAL_CODE_MODE` to `0` keeps Code Mode off, in the terminal as well. To cover people who use an account outside the organization or set up their own provider, the administrator had to use an MDM (device management) policy or a managed settings file, deployed before computers updated.

The notice gave two cautions. Newly created Claude Code managed settings should also set `parentSettingsBehavior` to `"merge"`, which keeps Desktop's policy. On Windows, a new managed settings file stops WSL sessions until you allow them.